No charge applies to earlier reasoning that a Claude model is unable to read: the API drops it and does not bill it. This matters to an application that hands a conversation from one model to a different one, or from one platform to another. The correct handling is to forward that content exactly as received, sending Claude's thinking blocks without modification.